New slides match an existing Google Slides deck when they are built from that deck's layouts and themes, and Claude can build them that way. Afterward, Claude can review what it made and flag hard-to-read text, overlapping elements, or items that run off the slide. Anthropic offers this through Claude for Google Workspace, an add-on in public beta as of October 6, 2026.